"Panes times rate, plus a ladder fee," reads the text a window-cleaning company's developer typed into the description of a pricing helper offered to Claude, hoping the arithmetic would run from there. Nothing in that definition executes.

In client-side tool use on the Claude API, a tool definition performs no calculation. It only signals to the application that a tool should be used, with whatever arguments Claude specifies, and the application's own code does the work. Anthropic's example insurance chatbot, which uses `claude-opus-5-6` and the Anthropic Python SDK, keeps both halves: a definition named `get_quote` and an ordinary Python function of the same name. When Claude's response ends in a `tool_use` block, the application passes that block's `input` to the function as `func_params`:

```python
premium = get_quote(**func_params)
```

The pane formula belongs in the company's equivalent Python function.